When a player quits an online chess-coaching service, the backend still has that player's Claude Platform ID cached in the worker that generates game reviews. The developer wonders whether to remove the record now and clear the cache later.

That ID belongs to a user profile, the per-customer record whose `uprof_` ID travels on Claude API inference requests. Account closure is one of two occasions for deleting a user profile; the other is an end customer asking to have their data erased.

For a customer who is leaving, the two steps have a fixed order:

1. Stop sending the user profile's ID on that customer's requests. Here, that means clearing it from the review worker.
2. Delete the user profile with `DELETE /v1/user_profiles/{id}`.

A delete can't be reversed, and the API refuses it with a `400` while the profile is attached to a workspace that hasn't been archived.